Cost per task fell from roughly $0.15 to $0.137 and then to $0.12 with no model swap and no lost accuracy: every run still passed 10 of 10 insurance claims. That outcome was measured on the Opus model in the Claude Cookbook cost optimization guide (August 9, 2026), across two trials per setting. The only thing changed was the Claude API `effort` parameter, which controls spending on thinking and tool-use tokens and was stepped from high to medium to low.